The CONTRIBUTING.md of anthropics/k12-teacher-skills, the GitHub repository for the agent skills included with Claude for Teachers, covers testing in one sentence under the heading "Running tests": "To test the skill or your changes, load them into Claude." The same method therefore applies both to a skill as it stands and to a contributor's modifications of it.